An admin tool written in Java for Claude Managed Agents (beta) might offer four actions on environments: show them all, show one, freeze one and remove one. Showing them all needs no input and maps to `list()`. The remaining three need an environment ID. Fetching one is `retrieve(environment.id())`. Freezing is `archive(environment.id())`, which leaves it read-only with existing sessions still continuing. Removal is `delete(environment.id())`, allowed only when no session references it. All four methods hang off `client.beta().environments()` in the Anthropic Java SDK.